**Doesn't the `/usage` cost in Claude Code keep adding up until I quit, even after `/clear`?**

*I remember clearing a conversation and seeing the old total still there, so I've been restarting Claude Code to get a fresh count.*

Your memory fits older versions. Before v2.1.211, the session totals in `/usage` went on accumulating across `/clear` for as long as the Claude Code process was running.

From v2.1.211 on, a restart isn't needed. When `/clear` starts a new session, the totals in the Session block reset, and the new session's total cost begins at $0. If you want the number for the work you just finished, run `/usage` before you run `/clear`.